**Jumping around a Claude Code conversation with terminal search**

A user of Claude Code's screen reader mode, available in version 2.1.181 and newer, can move through a conversation by searching in the terminal for the text that starts each kind of output. To find an earlier reply from Claude, search for `claude:`. One's own messages are found under `you:`, and tool activity under `tool:`. Prompts asking for permission start with `Permission Required:`.